**`agent_01...` and `env_01...` values in `ant apply` files**

An ID such as `agent_01...` or `env_01...` is the way to reference a Managed Agents resource that the repository's `ant apply` files do not manage. Paths are for resources that have their own file; IDs cover the rest. The Anthropic CLI sends any other value exactly as written.

```markdown
---
# deployments/nightly.md (reference fields only)
agent: ../agents/summarizer.md   # managed by a file: path
environment_id: env_01...        # not managed here: ID
---
```